**Computer use on Amazon Bedrock with Claude Opus 5.6**

*We're on Bedrock and our desktop automation agent uses `computer_20251124`. Can we change only the model and leave the tool alone?*

No, the tool has to change as well. Claude Opus 5.5 accepts the `computer_20251124` computer use tool on Amazon Bedrock, but Claude Opus 5.6 returns a 400 error for it.

The replacement is the `computer_toolset_20260801` toolset. Moving to it takes two pieces of work: switch your requests from `computer_20251124` to the toolset, and update your agent loop, the code that runs the model's tool calls and sends the results back. Plan both changes as part of your migration from Claude Opus 5.5, because requests that still name the older tool will fail on Claude Opus 5.6.